`storage_not_ready` and `authorization_check_unavailable` are both wait-and-retry codes for customer-owned storage, the Enterprise Frontier Safeguards (EFS, beta) feature that puts Sealed Safety Data in your own Amazon S3 bucket.

| Code | Where it appears | What to do |
| --- | --- | --- |
| `storage_not_ready` | A 503 error on Messages API requests, on Claude Platform, while a workspace's change is taking effect | Try again in a minute |
| `authorization_check_unavailable` | An Admin API Create Workspace request with a bucket attached; the workspace isn't created | Wait the seconds given in `Retry-After`, then resend |